Lena's company makes an invoicing tool and manages a Verified connector, which people connect to Claude. Newcomers who find the connector have no account yet, so her workaround is a help note telling them to leave, register on the website, and come back.

Sign in with Claude, which is in beta, removes that detour. A developer who manages a Verified connector can let people create an account with the service while they connect the connector to Claude. To link the connector and test sign-up, Lena opens her OAuth app in the Claude Console and navigates to Settings > Connectors. The condition is that the connector is Verified and she manages it. People who sign up with Claude don't have a password with her service, so she should also give them a way to recover their account.